A site reliability engineer named Kwame wants a check to run each time Claude executes a shell command. He typed the tool name the way he types it in a terminal, `"bash"`, in lowercase. His check is listed as active, yet it never runs and no error appears.

In Claude Code, a hook's `matcher` string names the tools that the hook responds to, and the matching is case-sensitive. Tool names are capitalized: `Bash`, `Edit`, `Write`, `Read`. The lowercase value `"bash"` matches no tool, so the hook never fires. A misspelled tool name fails silently in the same way.

Kwame needs to capitalize the name:

```json
"matcher": "Bash"
```

If the hook shows in `/hooks` and still does not fire, he can start a session with `claude --debug` and trigger the tool call to watch hook evaluation live.